**Q: I seem to remember Zoom has an official Docker sample for a headless Linux meeting bot. Does that exist, and is there one for raw recording too?**

A: You remember correctly, and there is a second sample for raw media. The Linux Meeting SDK guide in the Zoom plugin for Claude points to two repositories in Zoom's GitHub organization. `zoom/meetingsdk-headless-linux-sample` is the official headless bot with Docker, where headless means the bot joins meetings without a UI. `zoom/meetingsdk-linux-raw-recording-sample` covers raw audio/video access. The same guide warns that reference samples may have outdated method names, so verify signatures against the SDK header files.